`sub` in a workload authorization grant from a self-hosted Claude Managed Agents deployment has three parts: the deployment's issuer URL with `wimse` as the scheme in place of `https`, the path `/issuers/default/agent/`, and the agent ID. For an example issuer URL of `https://agents.example.com`, it takes this form:

```
wimse://agents.example.com/issuers/default/agent/AGENT_ID
```

`AGENT_ID` is a placeholder for the ID that the operator provides. One variation exists: if the operator also gives a tenant ID for that agent, the tenant ID replaces the word `default`.